**Q: Is there a discount for Claude Messages API calls if I'm fine getting the answers later?**

Yes: batch processing. You group many Messages API requests into one batch, Claude Platform works through them asynchronously, and you pay half the standard price.

The condition is the asynchronous part. You aren't holding a conversation open and reading each reply the moment it's generated, so batching suits work where nobody is waiting at a screen, such as summarizing an archive of meeting transcripts or running an evaluation set. A chat window where a person expects an immediate reply should stay on ordinary Messages API requests at the standard price.